Seven model IDs share one legacy capability on the Claude API's Messages API: `claude-fable-5`, `claude-haiku-4-5-20251001`, `claude-sonnet-4-6`, `claude-opus-4-5-20251101`, `claude-opus-4-6`, `claude-opus-4-7`, and `claude-opus-4-8`. They correspond to Claude Fable 5, Claude Haiku 4.5, Claude Sonnet 4.6, and Claude Opus 4.5, 4.6, 4.7, and 4.8. The capability is service tiers, which is available only on these select models. Its Priority Tier, where requests are prioritized over all others, further requires an existing capacity commitment, since new commitments are not available for purchase.